Claude Enterprise is Anthropic's offering for deploying Claude to a company's workforce. It gives every employee secure access to four things: Chat, Claude Cowork, Claude Code and the company's connectors. For the IT and security teams, Anthropic says it supplies the admin controls, management and visibility that those teams need.